**Rollout plan: replacing a Claude Managed Agents environment while sessions are live**

Suppose a service starts sessions on an old environment (the container template named by `environment_id`) and should move to deny-by-default networking. There are two ways to get there, and neither disturbs sessions that already exist.

**Option A: update in place.** Send `POST /v1/environments/{id}`. New containers receive the new config, and existing sessions keep the one they began with. For a while, old and new settings run side by side under a single ID.

**Option B: create a successor and retire the original.**

Step 1. Create the replacement with the TypeScript SDK, which adds `managed-agents-2026-04-01` automatically:

```ts
const env = await client.beta.environments.create({
  name: "my_env",
  config: {
    type: "cloud",
    networking: { type: "limited", allow_package_managers: true, allow_mcp_servers: true },
  },
});
```

This environment runs in Anthropic's cloud, denies traffic by default, and permits package managers and the agent's MCP servers.

Step 2. Try it with real work. A session created without `initial_events` is only registered, and its sandbox is not brought up until the session first needs it. A trial that stops at session creation has not run anything in a container.

Step 3. Point the service at the new environment's ID.

Step 4. Close the old one with `POST /v1/environments/{id}/archive`. From then on, new sessions cannot reference it, while those already on it keep running.

Leave step 4 until steps 2 and 3 are confirmed. Archiving is terminal, so the old environment will not be available as a fallback for new sessions afterwards.